**For our spend report, should I total up the per-thread costs or take the session's number?**

Take the session's number. In a Claude Managed Agents (beta) multiagent session, the session-level `usage.list_cost` is authoritative. Individual threads can report their own `usage.list_cost`, but those figures do not sum to the session total, for two reasons. The session figure additionally includes session running time, and each figure is rounded independently. A reconciliation check that expects the thread costs to equal the session cost will therefore flag a mismatch that isn't a bug. Per-thread figures can still show what each subagent's thread consumed, keeping in mind that `usage` is an optional field on a `SessionThread`.